**Q: I've been hunting around for a standalone Cobrowse product to sign up for and I can't find one. What do I actually need from Zoom before I can start?**

There is no standalone product to find: the Zoom Cobrowse SDK is a feature of the Zoom Video SDK. The zoom-cobrowse-sdk skill in the partner-built Zoom plugin (`anthropics/knowledge-work-plugins` on GitHub) lists three account requirements. You need a Zoom Workplace account with SDK Universal Credit. You need a Video SDK App created in Zoom Marketplace. Finally, you need the Cobrowse SDK credentials, which come from the Cobrowse tab of that Video SDK App. In practice, you create or open the Video SDK App first and find Cobrowse inside it.